Omar is designing his first agent with Claude, one that edits code, generates videos and publishes them. His plan has a single review at the very end, and he asks a colleague whether that is enough checking.

The rule for building Claude agents is stricter: every action an agent takes should be followed by some form of verification or inspection to confirm that the desired outcome was achieved. Claude operates blindly unless it can observe the results of what it does, a practice called environment inspection.

Omar can go through his plan and pair each action with a check. A click made with computer use tools is followed by the screenshot those tools return automatically. Generating a video is followed by verifying its quality and timing, for example with screenshots extracted by FFmpeg. Publishing is followed by confirming that the post reached the social platform successfully.